A sheet-music converter lets Claude split a review into jobs, and its parser assumes those jobs arrive as a tidy list. The developer wants it to survive other shapes too.

Anthropic's orchestration mode example for the Claude API (Python, `claude-opus-5-6`) cleans the `subtasks` input of its Workflow tool, which fans jobs out to parallel subagents, before use:

```python
def normalize_subtasks(raw) -> list[str]:
    if isinstance(raw, str):
        try:
            raw = json.loads(raw)
        except json.JSONDecodeError:
            raw = raw.splitlines() if "\n" in raw else [raw]
    if not isinstance(raw, list):
        return []
    return [task.strip() for task in raw if isinstance(task, str) and task.strip()]
```

A string is parsed as JSON first, which recovers an encoded array. When parsing fails, text with newlines is split into lines and text without one becomes a single subtask. Non-string and blank items are dropped, and any value that is still not a list produces `[]`.